Tidying an Amazon S3 bucket by hand is the wrong move while a workspace uses it as customer-owned storage in the Enterprise Frontier Safeguards (EFS) beta. Files that Anthropic wrote, leftovers included, need to remain as they are. Unless the organization is deleting the bucket's storage destination to end Anthropic's use of it, leftovers that it can't keep are a matter for its Anthropic account team.